During a code review, Lindiwe spots a line in a colleague's museum guide app. The app calls Claude on Amazon Bedrock from Python, and the colleague has handed over the guide's role description as a bare string: `system=system_prompt`. She isn't sure that is the right form.

It isn't the shape the call expects. The `system` parameter carries the system prompt, the guidance that sets Claude's role, and in the Amazon Bedrock `converse` call it expects a list of dictionaries with `"text"` keys. The string has to be wrapped:

```python
system_prompt = "You are a museum guide. Your job is to answer visitor questions about the exhibits."

response = client.converse(
    modelId=model_id,
    messages=messages,
    system=[{"text": system_prompt}]
)
```

The fix is to replace `system=system_prompt` with `system=[{"text": system_prompt}]`, a list containing one dictionary whose `"text"` value is the prompt.